**We're an invoiced Enterprise customer about to pilot Claude Tag in Slack. Is a spend cap mandatory, or is there some default ceiling protecting us?**

It isn't mandatory on an invoiced Enterprise plan, and there is no ceiling until you set one. Claude Tag usage bills to your invoice with no upper bound until a spend limit is in place.

For that reason, setting one is recommended. The spend limit is a monthly cap on how much Claude Tag can use, and it caps your exposure during the pilot. Team plans differ: there, buying credits and setting a spend limit are required before Claude Tag runs.